**One open-ended or reflective prompt**

Guided or structured practice alone is not enough for student-facing materials under the k12-teacher-skills rubrics, which Anthropic developed jointly with Learning Commons. Somewhere in what students receive there has to be a prompt that is open-ended or reflective, and the required minimum is one. The evals README lists this among the Rigor (R) checks, under the name student agency.